Scheduled skills in Claude for Manufacturing cannot depend on a file that someone dragged into the conversation. Such a file still serves a run the user starts, and it is logged with a cadence of "manual" to distinguish it from files that land in the export folder. Every file identified in onboarding Step 3 needs the user's confirmation before its identity is accepted. The results, with columns File pattern, What it is, System, Cadence and Covers, form the profile's `### Export files` table.